The head of legal at a medical device startup wants to include a lost-profits claim in a letter to a manufacturer, though she suspects the damages theory is a stretch.

When an argument is weak because contract language is ambiguous, authority cuts the other way or the damages theory stretches, the demand-draft skill in the claude-for-legal litigation-legal plugin tells Claude to flag it for the sender and not dress it up as solid. The flag follows this form:

> "The [claim / theory] here is weak because [authority / fact]. Options: (a) press it and frame as `[alternative framing]`, (b) drop it and rely on [stronger claim], (c) keep it as a hook but hedge the language. `[review — strategic call]`."

The `[review — strategic call]` tag leaves the choice among pressing, dropping and hedging with her.